**Troubleshooting async hooks in Claude Code**

These entries cover command hooks configured with `"async": true`, which Claude Code runs in the background while Claude keeps working.

**The hook's message never shows in the terminal.** This is expected. Once the hook exits, the `additionalContext` and `systemMessage` fields of its JSON response go to Claude on the next conversation turn, and you see neither one. Repeated output from an async `SessionStart` hook is an exception and is skipped.

**Claude doesn't seem to receive the response.** Check how the JSON is printed. It should be the only thing on stdout, or sit on a single line by itself when the script prints other text. If the response is spread across several lines, confirm that you run Claude Code v2.1.295 or later, which that layout requires.

**A notice such as `Stop hook reported a problem` appears.** The hook exited with code 2 and wasn't run with the `asyncRewake` option. The notice arrives on the next turn with a line of the hook's stderr. On some events, including `PreToolUse`, `PostToolUse`, and `Stop`, Claude Code forwards the stderr to Claude as well.

**A notice such as `Stop hook failed` appears.** The hook exited with a non-zero code other than 2. The accompanying stderr line is the place to start debugging.

**The hook dies partway through under `claude -p`.** Claude Code kills async hooks that are still running when a `claude -p` session ends, and it delivers results only during the session. Launch a fully detached process from the hook if the job has to continue afterward.